To learn what a Claude Managed Agents class, method, namespace or field is called in a given language, a developer can open that language's Anthropic SDK repository under `github.com/anthropics/` and search it. Useful search terms are `beta.sessions`, `beta.agents` and `BetaManagedAgents`, or whatever namespace the language uses as an equivalent. The matches are the SDK's beta bindings for the endpoints `/v1/environments`, `/v1/sessions` and `/v1/agents` and for related resources.